Anthropic's Claude Science product guide makes an argument about which labs and R&D organizations are pulling ahead. In its view, they are not the ones with the most compute or the biggest bioinformatics teams. They are the ones that have "collapsed the distance between a scientist's question and a defensible result." The guide says everyone else is still paying a "toil tax" on every experiment, and that the gap only compounds.